The `claudecode.evals.run_eval` command, which runs the SAST Evaluation Tool in anthropics/claude-code-security-review on a GitHub pull request, accepts three options besides the PR itself:

- `--output-dir PATH` sets the directory for results and defaults to `./eval_results`.
- `--work-dir PATH` sets the directory where git repositories are cloned and stored, with a default of `~/code/audit`.
- `--verbose` enables verbose logging to show detailed progress.

A run with verbose logging on a placeholder PR looks like this:

```bash
python -m claudecode.evals.run_eval example/repo#123 --verbose
```